**I'm new to prompt caching. If breakpoints can't go on Claude's thinking, does the thinking ever get cached at all?**

Yes. On the Claude API, you mark a cache breakpoint with `cache_control`, and a thinking block can't carry it. The block is cached anyway, as part of the content that comes before a later breakpoint. Consider this tool loop:

```text
User:      What's the weather in Paris?
Assistant: [thinking 1] [tool_use]
User:      [tool_result, cache breakpoint]
```

The breakpoint sits on the tool result, and `[thinking 1]` precedes it, so it's covered. In a tool loop, the history, including its thinking blocks, is cached when you send the request that contains the tool results.